**My agent works on a second directory outside its `cwd`, and that directory has its own `.claude/skills/`. Do I need to copy those skills over?**

Copying isn't necessary. In the Claude Agent SDK, pass that directory through `additionalDirectories` if you use TypeScript, or `add_dirs` if you use Python. The SDK hands each such directory to Claude Code as `--add-dir`, and as a result the project setting source also covers `<dir>/.claude/skills/` in every one of them. Skills stored there get discovered alongside your regular project skills.

This depends on the project source being loaded. Default `query()` options load it, but if you set `settingSources` (or `setting_sources` in Python) explicitly, you need `'project'` in the list for added-directory skills to stay available.